**Letting teammates build on a conversation with Claude**

One person's conversation with Claude can become a starting point for colleagues when they are able to read it and continue from the results. Inside a project shared on a Claude for Work plan (Team or Enterprise), several people can add documents and start chats in the same space, subject to their permissions. The step that lets teammates see a particular conversation and extend the work is making that project chat public.